**Q: After years of running agents, I always ask about lost context. I gather Dazzer counts resuming after a reset as part of its job. True?**

That's right. The Dazzer plugin, listed in the Claude plugin marketplace, includes a skill named keeping-your-place. It describes how an agent's working place survives three kinds of interruption: a reset, a compaction or a fresh session. The skill's description states, "Keeping that place is part of what the person installed Dazzer for." It also covers resuming when work carries on. The skill is one of seven that the plugin adds as rules for using Dazzer, a memory that you and your team's AI tools read from and save to.